Keeping the sandbox as tight as possible is the rule Claude Code v2.1.283 and later follows when it can't read a Boolean in an organization's managed `sandbox` settings. Until the administrator corrects it, a broken key that relaxes protection is read as `false`, which is what happens to `allowUnsandboxedCommands`. A broken key that activates the sandbox or a restriction is read as `true`, as with `enabled` and `network.allowManagedDomainsOnly`. The rule skips quoted `"true"`/`"false"` strings, which are honored as Booleans, and `failIfUnavailable`, which is discarded.